**Effort for agents that use adaptive thinking**

Effort changes how much Claude thinks. For a Claude API agent running with `thinking={"type": "adaptive", "display": "summarized"}`, it is the setting to adjust when more or less reasoning is wanted. Its effect can be checked with numbers: total `output_tokens` and `thinking_tokens` from `usage` over every request in a turn, change effort, ask the same question again, and set the two totals side by side.